**Is there a Claude plugin that explains things really simply, like for a kid?**

Yes. The eli5 plugin in the GitHub repository anthropics/claude-plugins-community contains a skill, also named eli5, that explains a topic as if to a 5-year-old. A skill here is a set of instructions for Claude, and this one is defined in the file `eli5/skills/eli5/SKILL.md`. Its description reads:

```
description: Explain a topic like I'm a 5 year old. Use when the user types /eli5 <topic> or asks for a dead-simple picture explainer of how something works.
```

That description names two situations for using the skill. One is the user typing `/eli5` followed by a topic. The other is the user asking for a dead-simple picture explainer of how something works.